A bookkeeper keeps a dozen Chrome tabs open while she closes the month's accounts, and she wants Claude to check a supplier's web page and fill in an online form without taking over the browser that she is working in. Anthropic addressed this in a changelog entry titled "Claude gets its own browser in Cowork." The entry announced that Cowork, in the Claude desktop app, has a built-in browser. With it, Claude can check pages, fill forms and handle the web part of a task without borrowing the user's Chrome browser. For the bookkeeper, the supplier's page and the form open in Cowork's own browser, so that part of the job does not need her Chrome.